**Is archiving safe if a session holds files we care about?**

*Longtime user, first risk detection cleanup on self-hosted Claude Managed Agents. Bulk-archiving the flagged agent's sessions looks like the fastest route, but one of them produced files my team still uses.*

Don't count on those files surviving. An archived session can lose its files, and there is no way to reverse the archive once it's done. Archiving also isn't your only choice. The reason to touch old sessions after a fix is that they retain the tools they began with, and you can address that by updating a session's tools instead. For the session with files you need, interrupt it if it's running and update its tools.